`setBatchManualFiatValue` is a TRES Finance mutation that reprices several subtransactions in one call. It takes `ids`, a list, and `newUnitValue`, a Float, and it computes `newUnitValue * amount`. It should therefore be used only when all subtransactions in the batch should have the same unit price. The tres-asc845-swap-reprice-skill, which reprices swap inflows under ASC 845, defaults to single `setManualFiatValue` calls. If the batch mutation is preferred for speed, the skill says to group inflows by asset where a uniform per-unit price applies.